**Telling the Claude API which deployment to return**

To choose which Managed Agents deployment the Claude API should retrieve, a caller puts that deployment's unique identifier, as a string, into the URL path after `/v1/deployments/`. No other value in the path varies on this beta endpoint, Get Deployment. A deployment here means an agent configured to run autonomously. The single path parameter that carries the identifier is called `deployment_id`.